The tools in Cowork's workspace changed in Claude Desktop v18.19841.1 (2026-12-01). Scripts that import `uno`, `unoserver` or `pyoo` began needing `libreoffice-python` instead of `python3`. A Python script with this line is one of them:

```python
import uno
```

Word 2003 XML files could show as XML or fail to convert. The Netpbm tools, such as `pnmtopng`, were removed from the workspace.